The example 200 response for List Session Thread Events, the Claude API's beta endpoint for Managed Agents thread events, shows two events with the same four fields: `id`, `type`, `content` and `processed_at`. The first looks like this:

```json
{
  "id": "sevt_011CZkZGPp1iBcp4kaQSihUm",
  "content": [
    {
      "text": "Where is my order #1234?",
      "type": "text"
    }
  ],
  "type": "user.message",
  "processed_at": "2026-03-15T10:00:00Z"
}
```

The second event in that example has the type `agent.message` and carries the agent's reply as a text block.